**Why do some project attachments fail when I download them all the same way?**

*My exporter walks a Claude Enterprise project's attachments through the Compliance API and sends every ID to one download call. Is that wrong?*

Yes. List project attachments returns entries in two shapes, and the `type` field on each entry tells you which one you have. A `project_file` is a file upload, and its content comes from Download file content. A `project_doc` is a plain-text document, and its content comes from Get project document content. Your exporter has to read `type` on every entry, branch on it, and call the content endpoint that matches. A single project can contain both shapes, so decide per attachment and not once per project.